To know which customer a given message belongs to, an application using one user profile for Enterprise Frontier Safeguards (EFS) on Claude Platform needs its own record. Log your identifier for the customer alongside each message ID. The whole-application user profile can't supply this information, because it covers the entire application and makes no distinction between one customer and another.